**Q: I'm drawing up a model inventory for our AWS account and got confused by Mythos. There's a 5, a 5.1 and a 5.2. What should I write down for each on Amazon Bedrock?**

Here is how the three break down:

- **Claude Mythos 5:** active on the `bedrock-mantle` endpoint as `anthropic.claude-mythos-5`.
- **Claude Mythos 5.1:** active on `bedrock-mantle` as `anthropic.claude-mythos-5-1`.
- **Claude Mythos 5.2:** not on `bedrock-mantle`. Amazon Bedrock serves it solely on `bedrock-runtime`.

Add a caveat beside the first two: Mythos 5 and Mythos 5.1 are limited-availability models, and verification is required to use them. They aren't among the open-access models. For reference, `bedrock-mantle` is Bedrock's Messages API endpoint for Claude, while `bedrock-runtime` hosts the `InvokeModel` and `Converse` APIs.